**The short "mannered prose" fix and its placement**

The short mannered prose instruction is a single sentence aimed at dense writing from Claude Fable 5.1. Mannered prose means metaphor and flourish used in place of direct statement. The instruction tends to work when the model's sentences run longer and its paragraph breaks come less often than Claude Fable 5's would. A user message is the preferred location, with the system prompt as the alternative.

```text
Please remove all mannered prose.
```